**An upgrade shouldn't touch session data, right? We're about to upgrade self-hosted Claude Managed Agents on Kubernetes and I wasn't planning a backup.**

That assumption fails in one case. Some earlier releases keep the `/workspace` volumes of deleted sessions instead of freeing them. Upgrading from one of those releases permanently deletes those volumes.

If your installed release is one of them and anyone still depends on files from a deleted session, copy those files out first and upgrade afterward. In the latest release, deleting a session frees its volume, usually within 20 minutes.